**Screenshots that the API turns away**

Testers at a game studio want an agent to click through a level editor on a very large virtual display. Their driver, the code that operates the desktop, captures the whole screen at native size and returns it. The Claude API rejects the request that carries the picture.

In the computer toolset, in beta in the Python and TypeScript SDKs, the `screenshot` and `zoom` tools return a `BetaScreenshotResult`, which reaches Claude as one image block. The SDK doesn't resize these images, and the API rejects an image over the model's limits.

Sizing is therefore the driver's job. Before returning from `screenshot` or `zoom`, the driver should bring the image within the limits of the model named in the request, such as `claude-opus-5-6`. It should also refuse a point outside the screenshot by raising `ToolError` (throwing it in TypeScript) instead of moving the value into range.